"Tool runner" is the name of a beta SDK feature for the Claude API that drives the agentic loop, the back-and-forth between Claude and your own tool code. In each round it sends the API request, notices any tool use requests in Claude's reply, runs the matching tool functions you supplied, and passes their results back to Claude. Rounds continue until Claude stops calling tools. It ships in the Python, TypeScript, Java, Go, Ruby, PHP and C# SDKs.